# Decision guide: three settings that stop project chats in Claude Desktop on 3P

A project chat is the conversation in which Claude starts a thread (a task of the project) for each piece of work and reads what the threads write. Claude Desktop on third-party (3P) 18.57950.1 or later offers one per project where tasks run on the device and `projectCoordinatorEnabled` is `true` in the configuration source that applies on the device. An organization that never set the key has nothing to undo, because the key is off until set. Otherwise, three settings stop project chats, with different results.

| Goal | Setting | Result for project chats |
| - | - | - |
| End coordination, keep projects | Turn `projectCoordinatorEnabled` off again | Read-only, showing **Project chats are turned off** |
| Hide Projects | Set `projectsEnabled` to `false` | They take no messages |
| Also turn off Claude's search of other chats and tasks | List `mcp__session_info__read_transcript` in `disabledBuiltinTools` | Projects have no project chat |

Turning `projectCoordinatorEnabled` off leaves users their projects and tasks, and it does not halt running work. A thread that is at work goes on, and the project's scheduled tasks keep running. Setting `scheduledTasksEnabled` to `false` stops them, but it stops all scheduled tasks, not only those of one project.

The third row is easy to trigger by accident. These `disabledBuiltinTools` entries turn off the search and the list of tasks, and the second name removes project chats as well:

```json
[
  "mcp__session_info__list_sessions",
  "mcp__session_info__read_transcript"
]
```

An administrator who wants project chats to remain lists `mcp__session_info__conversation_search` instead of those two names. It turns off both the search and the list of tasks in version 20.3155.0 or later, and only the search before that.